Steering guidance for adaptive thinking is prompt text that influences when Claude Opus 4.8 chooses to think. It applies once thinking is enabled with `thinking: {type: "adaptive"}`. Large or complex system prompts can make the model think more often than you want, and an instruction like this one counteracts that:

```text
Thinking adds latency and should only be used when it will meaningfully improve answer quality — typically for problems that require multistep reasoning. When in doubt, respond directly.
```

Measure how the change affects performance, as with any prompt edit.